Filling in a vendor-comparison sheet for an autonomous stock-photo tagger, a product engineer reaches two columns: "release stage" and "where can we run it." She suspects the stage might differ from cloud to cloud. For Claude Managed Agents it does not. The feature is in beta, and that status is the same on all four supported platforms: the Claude API, Amazon Bedrock, Claude Platform on AWS, and Claude Models on Google Cloud (Anthropic managed). Her sheet gets four rows, each marked beta. The beta header that goes with the feature is `managed-agents-2026-04-01`, which she records for whoever writes the integration. The beta stage also shows in the Python SDK, where agents are created under the beta namespace with `client.beta.agents.create`.